**Q: Users keep asking for conversations that don't land in their history. Can I allow that in Claude Desktop on 3P, and is there a catch?**

Set `incognitoChatsEnabled` to `true`. The key is off by default and works in Claude Desktop on third-party platforms (3P) 20.10192.0 or later. It lets users start incognito chats, which stay out of the user's history and search, and in which Claude doesn't use memory.

There are two cautions. Update your devices before you add the key, because earlier versions don't recognize it. And Claude Desktop deletes incognito chats from the device, with no way to recover them, so leave `incognitoChatsEnabled` unset if your organization must keep users' conversations.